A supervising analyst once saw a company sheet go out with percentages that did not add up. Now he asks when, in an AI-assisted workflow, the math gets checked.

In the S&P Global plugin's tear-sheet skill (anthropics/financial-services on GitHub), arithmetic validation is enforced in Step 3b, Calculate Derived Metrics, before document generation begins. That dedicated pass validates five things:

- Margins, such as EBITDA Margin = EBITDA / Revenue
- Growth rates, as (Current − Prior) / Prior
- Segment totals against total revenue, omitting the total row if they do not match within rounding tolerance
- "% of Total" columns, which should sum to ~100%
- Valuation cross-checks, such as EV / Revenue against the stated multiple

If a check fails, the skill tells Claude to attempt recalculation from raw data and, if the result is still inconsistent, to flag the metric "N/A". Its reason: "Quiet math errors in a tear sheet destroy credibility."